Tomasz, a contractor maintaining agents for a bike-rental business, needs to change one stored service login. His Python call passes two IDs one after the other, and Python rejects the arguments.

In the Anthropic Python SDK, the beta methods for a single credential live on `client.beta.vaults.credentials`. Credentials are nested under vaults, and in these methods `vault_id` is keyword-only, meaning it must be passed by name. The credential's ID comes first:

```python
creds = client.beta.vaults.credentials
creds.retrieve(credential_id, vault_id=vault_id)
creds.update(credential_id, vault_id=vault_id, **params)
creds.delete(credential_id, vault_id=vault_id)
creds.archive(credential_id, vault_id=vault_id)
```

`retrieve` uses GET, `update` uses POST and `delete` uses DELETE, all at /v1/vaults/{vault_id}/credentials/{credential_id}. `archive` sends POST to that path plus /archive. Only `delete` returns a `BetaManagedAgentsDeletedCredential`; the other three return a `BetaManagedAgentsCredential`. Tomasz wants `update`, with `vault_id=` spelled out.